The tool search tool on Claude Platform returns its results as `tool_reference` blocks, each pointing to a tool that matched Claude's search. The API runs the search and returns up to 5 matches by default, although Claude can set a `limit` in its search input. The API then automatically expands the references into full tool definitions, and Claude selects from the discovered tools and calls them. This flow applies to Claude 4.5 and later models.